Turbine telemetry at a wind farm operator runs on Kubernetes, and each release is a base manifest plus a few Kustomize overlays. Asked to give Claude a route to the telemetry service, the developer hopes to add one more overlay and let certificates appear automatically.

An MCP tunnel in Claude Enterprise can be installed this way, since the Helm setup path also covers Kustomize and `kubectl apply`. Both methods, however, require the option named "your own server certificate". The server certificate belongs to the proxy of the tunnel stack, the software being deployed.

The work divides as follows:

- The developer's team creates the certificate authority (CA).
- An Owner or Primary Owner adds that CA in claude.ai.
- The CA key remains in the operator's own certificate system.
- The team issues the proxy's server certificate, then checks and renews it.

Supplying only a CA is not enough for these two deployment methods.